Owen, the lone sysadmin at an architecture firm, wants a one-off terminal command to take a rendering bot out of a workspace, with no script around it.

A curl call to the Claude API's Delete Service Account Workspace Member endpoint does it, passing the credential as a bearer token:

```bash
curl https://api.anthropic.com/v1/organizations/workspaces/$WORKSPACE_ID/service_accounts/$SERVICE_ACCOUNT_ID \
    -X DELETE \
    -H 'anthropic-version: 2026-10-21' \
    -H "Authorization: Bearer $ANTHROPIC_API_KEY"
```

The variable name can mislead. Whatever Owen stores in `ANTHROPIC_API_KEY` must be an OAuth access token with the `org:admin` scope, from `ant auth login --scope org:admin` or a workload identity federation rule, because Admin API keys are not accepted. He sets `WORKSPACE_ID` and `SERVICE_ACCOUNT_ID` to the two IDs. An archived workspace returns 400, and a delete against the implicit default-workspace membership returns 200 without removing it.